**Q: A plugin I already have in Claude Code is missing one of its declared dependencies. What makes Claude Code go and fetch it?**

Beyond the first `claude plugin install`, several operations install a missing declared dependency:

- running `/reload-plugins` in a session
- an auto-update of the marketplace that the dependent plugin comes from
- running `claude plugin install` again on the dependent plugin
- running `claude plugin marketplace add`

On Claude Code v2.1.319 or later, updating the dependent plugin does it too, unless non-essential traffic is turned off.

None of these will install a dependency with a `command` source or run a dependency's `headersHelper`. A dependency with a `command` source, or one whose marketplace entry sets a `headersHelper`, is one you install yourself.